**Decision guide: what an Anthropic Sandbox Runtime ask callback should return**

The ask callback is the optional function passed to `SandboxManager.initialize` that rules on a host no network list decided.

**To allow:** resolve to `true`. No other value allows.

**To deny without explanation:** resolve to `false`, and the violation line says `user denied`.

**To deny and explain:** resolve to `{ allow: false, reason: '...' }`. The reason replaces the generic text in the violation line, telling whoever reads the `<sandbox_violations>` block (a model included) why and what to do instead. It also reaches the sandboxed client as the status phrase of the `403` reply to its CONNECT.

**Anything else** denies with the generic reason, truthy or not. Even `{ allow: true, reason: '...' }` denies, and its reason is dropped.

**If the code may meet an older release:** until the first release after 0.0.79, any truthy answer (`1`, a string, any object) allowed the connection, so the deny object would be read as an allow there. Test the flag first:

```typescript
const deny = (reason: string) =>
  SandboxManager.askCallbackDenyReason
    ? { allow: false as const, reason }
    : false

await SandboxManager.initialize(config, async ({ host, port }) => {
  if (await userApproves(host, port)) return true
  return deny(`${host} was not approved for this session`)
})
```

**When wording the reason:** write one line of plain text, because it is sanitized before storage. A run of control or invisible characters collapses to one space. Angle brackets are stripped, so `re-run with <host> listed` becomes `re-run with host listed`. The ends are trimmed and the text is cut to 500 UTF-16 code units. If nothing remains, `user denied` is used.